# Lookup table: model IDs and platforms for Claude structured outputs

Before adding a JSON schema to a Claude request through structured outputs, confirm two things: that the model ID is supported, and that the platform offers the feature.

## Supported models by family

| Family | 5-series IDs | 4-series IDs |
|---|---|---|
| Fable | claude-fable-5-2, claude-fable-5-1, claude-fable-5 | none listed |
| Mythos | claude-mythos-5-2, claude-mythos-5-1, claude-mythos-5 | none listed |
| Opus | claude-opus-5-6, claude-opus-5-5, claude-opus-5 | claude-opus-4-8, claude-opus-4-7, claude-opus-4-6, claude-opus-4-5-20251101 |
| Sonnet | claude-sonnet-5-6, claude-sonnet-5-5, claude-sonnet-5 | claude-sonnet-4-6 |
| Haiku | claude-haiku-5-5 | claude-haiku-4-5-20251001 |

One more model sits outside these columns: claude-mythos-preview also supports structured outputs. Counting it, the list has twenty entries, made up of thirteen 5-series models, six 4-series models and the preview. Two IDs carry a date suffix, claude-opus-4-5-20251101 and claude-haiku-4-5-20251001, and both belong to the 4-series.

## Supported platforms

| Where | Offering | Status |
|---|---|---|
| Anthropic | Claude API | stable |
| AWS | Amazon Bedrock | stable |
| AWS | Amazon Bedrock (bedrock-runtime) | stable |
| AWS | Claude Platform on AWS | stable |
| Google Cloud | Claude Models on Google Cloud (Anthropic managed) | stable |
| Google Cloud | Claude Models on Google Cloud (Google managed) | stable |
| Microsoft | Microsoft Foundry | stable |

All seven offerings carry the same status, so structured outputs is not a beta feature on any of them. AWS accounts for three of the seven and Google Cloud for two.

To use the tables, find the family row, check that the exact ID appears in it, and then find the platform. Opus has the widest coverage, with seven IDs across both series, while Haiku has one ID in each series.